**Tightening a review job so new `reach` values are not missed**

Listing risky values one by one leaves out anything introduced later. To avoid that in a Plugins API security inventory (Claude Enterprise), invert the check and flag whatever is not the narrowest category, which sweeps in `privileged`, unclassified `null` and future values. The value to compare `reach` against is `contained`. Plugins lacking a completed scan can be added too, by testing `content_scan` and `content_scan.assessment` for `null`, although an organization with content scanning turned off may then see all of its plugins flagged.